**New to Claude Code here. It says "1M context is turned off" and I don't remember switching anything off. Where should I look?**

Look at the `CLAUDE_CODE_DISABLE_1M_CONTEXT` variable. The Claude Code message `1M context is turned off` is tied to that variable, so check whether it is set for your session.

```
CLAUDE_CODE_DISABLE_1M_CONTEXT
```

This is different from messages about a conversation outgrowing its space, such as `Prompt is too long` or `Context limit reached · /compact or /clear to continue`. Those are request errors about size. `1M context is turned off` points to the variable. The message applies to the CLI, the Desktop app and cloud sessions, which all wrap the same Claude Code CLI.